Priya maintains an MCP server that wraps a CI/CD pipeline, and every build becomes a background job. When a client asks what is running, her server returns thousands of entries in one reply.

Paginated listing in MCP tasks addresses this. SEP-1686 (Tasks, created 2025-10-20) is a historical record of the experimental tasks feature in the `2025-11-25` Model Context Protocol specification; the draft specification moves tasks into the `io.modelcontextprotocol/tasks` extension (SEP-2663). Under SEP-1686, the receiver (the party handling task-augmented requests, here Priya's server) SHOULD use cursor-based pagination to cap how many tasks one `tasks/list` response holds. Whenever more tasks remain, the response MUST include `nextCursor`, and that field is absent once no results are left. The request has a single optional parameter:

```typescript
{
  cursor?: string; // Optional cursor for pagination
}
```

A client fetches the next page by sending the `nextCursor` value back as `cursor`.